**Q: What does the assistant-ui example in Anthropic's claude-quickstarts repo actually build?**

It builds a spreadsheet analyst in a chat window, and it lives at `managed-agents/assistant-ui`. The app has two parts. assistant-ui, a set of chat UI primitives, is the whole frontend: the composer where you type, the thread, the sidebar and the tool cards. The whole backend is Claude Managed Agents, the agents Anthropic runs for you, with one session per conversation. That session holds the transcript, runs `bash` with pandas inside a sandbox, and streams every step back to the app as events.